A migration to Claude Models on Google Cloud (Google managed) from Claude Models on Google Cloud (Anthropic managed) includes several checks besides the client swap. Confirm that the project and the calling identity meet the access requirements, such as an IAM role with `aiplatform.endpoints.predict`. Verify that your code uses no unsupported feature, such as the Files API or the Message Batches API. Run a test request, and then run your own code. Before production traffic moves, read about the rate limits that Google Cloud manages.